**I thought any Claude organization could manage its IP allowlist by API, from anywhere. Are there exceptions?**

Several, on the Admin API's IP allowlist endpoints (beta, `admin-ip-allowlist-2026-10-22`):

- Organizations managed by a cloud platform can't use the endpoints and receive a 403 or 404.
- An organization type the endpoints don't serve, for example one that is no longer on Claude Enterprise, receives 400 `organization_type_not_supported`. Use a credential from a Claude Console or Claude Enterprise organization.
- When Anthropic sets your list, reads succeed but replacing it returns 403 `ip_allowlist_changes_disabled`. Contact Anthropic support.
- A request sent from a Claude sandbox with restricted network access returns 403 `sandbox_egress_restricted`. Make the call from outside that sandbox.